**Q: After Zoom sends the user back to my callback, the plugin's example saves both tokens and marks them as expiring an hour later, right?**

That matches the SaaS OAuth guide in the partner-built Zoom plugin in Anthropic's knowledge-work-plugins repository. Following the OAuth callback, the app exchanges the authorization code for an `access_token` and a `refresh_token`. Both are encrypted and stored on the user's database record, together with a `token_expiry` of `Date.now() + 3600000`, which is one hour later.

```javascript
const { access_token, refresh_token } = await exchangeCode(code);

await db.users.update({
  zoom_access_token: encrypt(access_token),
  zoom_refresh_token: encrypt(refresh_token),
  token_expiry: Date.now() + 3600000
}, { where: { id: userId } });
```